**How do an MCP client and server tell each other about optional features that aren't part of the core protocol?**

Model Context Protocol (MCP) revision `2026-07-28` calls those features extensions, and both clients and servers advertise them in the `extensions` field of their capabilities. That field is a map: each key is an extension identifier, and each value is a settings object for that extension. Identifiers MUST follow the naming rules for `_meta` keys, and the prefix is mandatory, as in `io.modelcontextprotocol/tasks`. A server's capabilities might contain this:

```json
{
  "capabilities": {
    "tools": {},
    "extensions": {
      "io.modelcontextprotocol/tasks": {}
    }
  }
}
```

Here the key names the Tasks extension, and the value is its settings object.